**Q: I dropped the renewed cert onto our second MCP tunnel host with `mv`, but the proxy hasn't picked it up. What's the proper procedure?**

A running proxy doesn't see a file that was replaced by `mv` or `install`, so you need to create both containers again. On a Claude Enterprise MCP tunnel using Docker Compose, do the following after every renewal or new certificate authority (CA):

1. Copy `data/tls.crt` and `data/tls.key` from the first host, which is the one set up first.
2. Set both files to owner `65532` and mode `0600`, and delete any copy left from the transfer.
3. Create both containers again so that the new files load.

When there is more than one added host, update them one at a time.